**MCP Apps: what they are**

MCP Apps are interactive UI applications built on the Model Context Protocol (MCP). An MCP App combines two MCP primitives, tools and resources. In a typical project, the server registers a tool and also serves the app's UI as a resource. Because both primitives are involved, developers are advised to be familiar with MCP tools and with MCP resources before they start building an MCP App.